**So /deadlines in the clinic plugin is purely a tracker, with no filing and no reminders?**

That's right. The `/deadlines` skill in the legal-clinic plugin (anthropics/claude-for-legal) keeps track of dates and stops there. It does not file or serve documents; filing takes place outside the plugin. It also sends no scheduled notifications and pushes nothing to anyone, and its warnings show up in the report only when the skill is invoked. The skill does mention that a scheduled cron could be added later, with the condition that each clinic's professor would have to opt in explicitly.